Added hosts in a Docker Compose deployment of the Claude Enterprise MCP tunnel stack don't renew the server certificate themselves; they rely on you to copy over each new one. Renewal, available with the setup token and your own CA options, happens solely on the first host through the daily schedule created at setup. Compare dates host by host by inspecting `data/tls.crt` in the deployment directory:

```bash
sudo openssl x509 -in data/tls.crt -noout -enddate
```